**Q: A member connected a folder in Cowork, but Claude can't save anything into it. We recently turned on `allowManagedPermissionRulesOnly`. Is that the cause?**

Probably, if the task is one that asks before edits. `allowManagedPermissionRulesOnly` is a Claude Code managed setting, and it reaches Cowork (local mode) because Cowork in Claude Desktop runs Claude Code on the member's computer. With the key set, in a Cowork task that asks before edits, Claude can't write to the folders a member connects until you, the administrator, add allow rules for those folders.

Cowork tasks read managed settings only from a `managed-settings.json` file on the computer or a Claude Code policy from your device management tool. They ignore these settings when the Claude Desktop policy sets `requireCoworkFullVmSandbox` to `true`.